A contractor inherits a Zoom video project that was started from a sample, and its credential names differ from the ones she sees in newer material. She wants to know which spelling to keep. The Video SDK environment variable reference in the Zoom plugin, a partner-built Claude plugin in Anthropic's knowledge-work-plugins repository, notes that some older samples use `ZOOM_SDK_KEY` and `ZOOM_SDK_SECRET`, and it recommends the explicit `ZOOM_VIDEO_SDK_*` names instead. Those names state that the credentials belong to a Video SDK app. She renames the variables in the `.env` file and in the code that reads them:

```bash
ZOOM_VIDEO_SDK_KEY="your_video_sdk_key"
ZOOM_VIDEO_SDK_SECRET="your_video_sdk_secret"
```

Both values are found in Zoom Marketplace under the Video SDK app's App Credentials, and the secret stays on the server only.